Some Git hosts use a private certificate authority. For agents on a self-hosted Claude Managed Agents server to clone from and push to such a host, adding it to the allowed hosts in the settings file is only part of the procedure. You also need to trust the host's private certificate authority, and then apply the change to the server.